**Can someone paste the exact competitor-analysis format Anthropic uses as an example for Claude? I half remember it had SWOT in it.**

Here is the sample block from Anthropic's market-intelligence prompt:

```text
<competitor>
  <name>Rival Inc</name>
  <overview>A 50-word summary.</overview>
  <swot>
    <strengths>- Bullet points</strengths>
    <weaknesses>- Bullet points</weaknesses>
    <opportunities>- Bullet points</opportunities>
    <threats>- Bullet points</threats>
  </swot>
  <strategy>A 30-word strategic response.</strategy>
</competitor>
```

Four children sit under `<competitor>`: `<name>`, `<overview>`, `<swot>` and `<strategy>`. SWOT stands for strengths, weaknesses, opportunities and threats, and each has its own tag with "- Bullet points" as the placeholder. The overview calls for 50 words and the strategy for 30. The prompt introduces the block to Claude with "Output following this example format:" and names the companies to analyze after it.